Tomás built a hobby app that lets people connect an AI assistant to their own recipe notes through a Model Context Protocol (MCP) server. A small restaurant chain now wants a version for its staff, and he wonders whether the same approval step still suits.

For his consumer users it does. In a standard MCP deployment, each user independently authorizes an MCP client to access each MCP server. That user-driven model is ideal for consumer applications, because individuals keep control over what accesses their data.

Inside a company, the same model creates friction and security gaps, since every employee makes separate authorization decisions for every server. For the restaurant chain, MCP offers the Enterprise-Managed Authorization extension (`io.modelcontextprotocol/enterprise-managed-authorization`), which moves those decisions to the organization's identity provider (IdP), where the IT or security team manages access policies in one place.